**`ALLOWED_ORIGINS`**

`ALLOWED_ORIGINS` is the origin allow-list of the MCP Inspector (v2) web backend. It stops other web pages from driving the backend. Its reach has a limit: a request that arrives with no `Origin` header skips the check entirely. Requests from curl, from a script or from any other non-browser client fall into that group, so for those clients the backend's API token is the real guard.